The HighQ plugin for Claude, which gives Claude read-only access to a team's HighQ matter data, lists 18 tools on the Claude marketplace. Four of them are file and folder tools: `get_file_metadata`, `get_file_text`, `list_files` and `list_folders`. The set also includes `list_favourites` and a search tool, `search_content`.